"I typed the address from memory," admits the developer of a furniture-assembly chat helper whose calls to the Claude API now fail with `jwt_issuer_mismatch`. The helper uses Workload Identity Federation, swapping a JWT-SVID, the short-lived token from Idira Secure Workload Access (SWA), for an Anthropic access token.

The token's `iss` claim names its issuer and is expected to equal the issuer URL registered with Anthropic. Decode a JWT-SVID where the workload runs, never in a web-based decoder since it's a live credential, and read `iss`. Then confirm that the value is the SWA trust domain's issuer URL; the fix applies only in that case. If it is, paste that exact string into the federation issuer's `issuer_url`. A trailing slash counts, so if `iss` ends with one, `issuer_url` keeps it too.